InvokeModel over raw HTTP identifies the Claude model in the URL path, so the JSON body has no model field. On Amazon Bedrock's `bedrock-runtime` host, the request is signed with AWS SigV4, and the body carries `anthropic_version` set to `bedrock-2023-05-31`.

```bash
curl https://bedrock-runtime.us-west-2.amazonaws.com/model/global.anthropic.claude-opus-5-6/invoke \
  --aws-sigv4 "aws:amz:us-west-2:bedrock" \
  -u "$AWS_ACCESS_KEY_ID:$AWS_SECRET_ACCESS_KEY" \
  -H "x-amz-security-token: $AWS_SESSION_TOKEN" \
  -H "content-type: application/json" \
  -d '{
    "anthropic_version": "bedrock-2023-05-31",
    "max_tokens": 1024,
    "messages": [{"role": "user", "content": "Hello, world"}]
  }'
```

Here `-u` passes the access key ID and secret key, and the `x-amz-security-token` header passes the session token.